Some answers in Jonas's live-captioning prototype seem to arrive differently from others, and before comparing timings he wants to tag each Claude response with the level of service and the pace setting under which it ran.

The `BetaUsage` object in the Claude beta Messages API reports both. `service_tier` says which tier the request used, and its value is `"standard"`, `"priority"`, `"batch"` or null. `speed` gives the inference speed mode used for the request, and its value is `"standard"`, `"fast"` or null.

These are separate fields that happen to share the value `"standard"`, so a log line that says only "standard" is ambiguous. Jonas records each value under its own name and allows for null:

```python
tier = usage["service_tier"]  # "standard", "priority", "batch" or None
mode = usage["speed"]         # "standard", "fast" or None
```